A ski-rental booking assistant is maintained by two people in different time zones. One has built an encryption key in Azure and is about to log off. The other will connect it to Claude overnight and can't ask follow-up questions.

For a customer-managed encryption key (CMEK) in Azure Key Vault, the message left behind needs three values: the vault URI, the key name, and the tenant ID. The colleague types them into the **Vault URI**, **Key name**, and **Tenant ID** fields of the add-key dialog. Those fields are the same on Claude Platform and on Claude Enterprise. A fourth field, **Client ID**, is left blank. The dialog also displays an **Organization tag**, and the colleague should confirm that the Azure key carries that tag before clicking **Add**.